**Q: We're designing the log line for our service's Claude API calls (Python). Which field will matter if we ever escalate a failure to Anthropic?**

A: Record `_request_id`. That is the value to log when you report a failure to Anthropic. Every response object in the Anthropic Python SDK exposes it, and it comes from the response's `request-id` header.

```python
import logging
import anthropic

logger = logging.getLogger("claude")
client = anthropic.Anthropic()

message = client.messages.create(
    model="claude-opus-5-6",
    max_tokens=1024,
    messages=[{"role": "user", "content": "Summarize today's build status."}],
)
logger.info("request_id=%s", message._request_id)
```

The logged value looks like `req_018EeWyXxfu5pfWkrYcMdjWG`. Copy it from your logs into the failure report. The leading underscore is no reason to avoid it, since the property is public.